To rescue finished trail maps before the container is removed, a hiking-guide publisher races a copy command against shutdown. Sometimes the copy loses.

A mounted directory removes the race. In Claude Managed Agents (beta), a spawn script launches one self-hosted sandbox per session, and the example script gives each session its own host folder:

```bash
mkdir -p "/host/outputs/$ANTHROPIC_SESSION_ID"
```

Its `docker run --rm` command then mounts that folder with this option:

```bash
-v "/host/outputs/$ANTHROPIC_SESSION_ID":/workspace
```

The session's deliverables remain retrievable there after the sandbox exits. `/host/outputs` is only a placeholder for a host directory that you choose. Expect more than the maps, because the mount also picks up the downloaded `skills/` tree and any intermediate files. The publisher's collection step should select the finished files instead of shipping the whole folder.